`GET /v1/compliance/apps/artifacts/{artifact_version_id}/content` is the Download artifact content endpoint of the Compliance API, which is part of the Claude API. It uses the HTTP GET method. The path has one variable segment, `{artifact_version_id}`, which sits between `/artifacts/` and `/content` and is replaced with the ID of the artifact version being requested. Calling the route on `https://api.anthropic.com` returns the full text content of that artifact version.

```
GET /v1/compliance/apps/artifacts/{artifact_version_id}/content
```